`max_uses`, `citations`, and `cache_control` are web search and web fetch fields from the Messages API that Claude Managed Agents (beta) does not offer. They can't be set for the `web_search` and `web_fetch` tools of the agent toolset. The fields that do carry over are `allowed_domains`, `blocked_domains`, `max_content_tokens`, and `user_location`.